**On the commerce-agents merchant agent, I suspect even numeric limits like `max_search_results` affect the cached prefix. Correct?**

Correct. In Anthropic's anthropics/commerce-agents reference code, `max_items_per_change` and `max_search_results` set `maxItems` and `maximum` on tool schemas, so their values become part of the tool list. The commerce-prompt-caching skill therefore counts them as prompt bytes, its term for settings that render into the static system text or the tools.

The other prompt-byte fields of `MerchantAgentConfig` (`merchant_agent/config.py`) are `enable_analysis`, `require_host_approval`, `approval_surface` and `stage_shows_preview`, plus the system switches `enable_listing_edits`, `enable_inventory`, `enable_pricing` and `enable_campaigns`. Changing any of them is a redeploy and a cache miss on the next request.